**Getting the Zoom Contact Center interface on screen in iOS**

An iOS app shows the Zoom Contact Center interface by pushing a view controller that the SDK returns. Several steps come earlier: with a prepared `ZoomCCItem` in hand, the app obtains a service instance, assigns a delegate and initializes the service, logging in only where that is required. The call that returns the view controller is `fetchUI`, the last step of what the Zoom plugin for Claude, in `anthropics/knowledge-work-plugins`, calls the service initialization pattern.

```
4. Get service instance
5. Set delegate
6. Call initialize(with:)
7. Call login() where required
8. fetchUI and push returned view controller
```